**Reply.io MCP for Claude: tools compared by area**

Reply.io MCP for Claude is a Claude marketplace plugin for running Reply.io outreach from Claude. The tools on its listing include those below, grouped by what their names refer to. Each name begins with `reply_`.

| Area | Tools |
|---|---|
| Sequence steps and contacts | `reply_add_sequence_steps`, `reply_add_contact_to_sequence`, `reply_change_status_in_sequence` |
| Sequence schedule and senders | `reply_assign_schedule_to_sequence`, `reply_assign_email_account_to_sequence`, `reply_assign_email_account_to_sequence_contacts` |
| Sequence administration and results | `reply_archive_sequence`, `reply_change_sequence_owner`, `reply_compare_sequence_performance` |
| Message approval | `reply_approve_message`, `reply_bulk_approve_messages` |
| Knowledge bases, offers, playbooks | `reply_add_knowledge_base_source`, `reply_attach_knowledge_base_to_sequence`, `reply_attach_offer_to_sequence`, `reply_attach_playbook_to_sequence` |
| Notes and contact ownership | `reply_add_account_note`, `reply_add_contact_note`, `reply_change_contact_owner` |
| Blacklists | `reply_blacklist_contact`, `reply_add_blacklist_domains` |
| Inbox and tasks | `reply_change_inbox_category`, `reply_complete_task` |
| Mailboxes | `reply_bulk_tag_email_accounts`, `reply_connect_email_account_warmup` |

Several names come in pairs that are easy to confuse. Ownership appears twice, once for contacts (`reply_change_contact_owner`) and once for sequences (`reply_change_sequence_owner`). Notes have one tool for accounts and another for contacts. Blacklisting likewise has one tool named for a contact and another named for domains.

The verbs follow a pattern too. Schedules and email accounts use "assign" when they are tied to a sequence, while knowledge bases, offers and playbooks use "attach". Two of these tools carry "bulk" in their names: `reply_bulk_approve_messages` and `reply_bulk_tag_email_accounts`.